**Which value resumes a workflow run in the TypeScript Agent SDK**

Resuming a workflow run requires a handle from the original launch, and the handle depends on where the run executed. A run sent to a cloud session (`status: "remote_launched"`) has no run identifier in its output, so the cloud session URL in `sessionUrl` serves that purpose. Otherwise, a later call to the `Workflow` tool takes a `resumeFromRunId` value, which comes from the `runId` field of the earlier `WorkflowOutput`.

```typescript
function resumeHandle(output: WorkflowOutput): string | undefined {
  return output.status === "remote_launched"
    ? output.sessionUrl
    : output.runId; // pass as resumeFromRunId
}
```